**Overlapping calls under async tools**

Under async tools, a beta feature of Claude Managed Agents, calls can run at the same time, and that includes calls that change the same files. The API makes no promise in the other direction either: it doesn't guarantee that any given pair of calls overlaps. For `bash` in a self-hosted sandbox, several calls can be open together, and the worker determines which shell runs each of them.